**My engineering coursework involves polar and parametric curves. Am I right that the Graphing Calculator plugin for Claude is meant to cover those too?**

Yes, both are named explicitly. The Graphing Calculator plugin in the Claude marketplace includes a component called graphing-calculator, and its description says to use it when someone wants the graph of a formula. The examples it gives are a line, a parabola, a sine curve, a circle, an inequality, a polar or parametric curve, and a surface in 3D. These are introduced with "such as", so they illustrate the kinds of formula intended. The description also names physics and engineering among the fields that a graphing task may come from, which matches your coursework.